Claude Code's headless mode was used by Hércules Gimenes, Software Engineering Lead on Brex's Product AI team, during a company hackathon. With it he built a sophisticated submission agent in just a few hours. Anthropic's October 2025 article on Brex says such a build would typically take days of development, and presents it as one of the surprising use cases that emerged as Brex teams adopted Claude Code, Anthropic's agentic coding solution.